**Where's the switch for interleaved thinking? I can't find one for the Messages API or Managed Agents.**

Interleaved thinking, Claude's reasoning between tool calls, comes as part of adaptive thinking, in which Claude determines when a result needs more thought. How you get it depends on the product:

* **Messages API:** it is on by default, as part of adaptive thinking.
* **Managed Agents:** it is always on. Managed Agents sets adaptive thinking, and interleaving comes with it.

The exceptions are Claude Opus 4.5 and Claude Haiku 4.5. Those two models interleave only with the deprecated extended thinking and the beta header `interleaved-thinking-2025-05-14`, through the Messages API.